**`PermissionResultAllow` and `PermissionResultDeny` (Python Claude Agent SDK)**

`PermissionResultAllow` and `PermissionResultDeny` are the two results a Python `can_use_tool` approval callback returns. `PermissionResultAllow(updated_input=input_data)` lets the tool execute with the original or a modified input. `PermissionResultDeny(message=...)` stops the tool from executing, and Claude sees the message. Both classes, together with `ToolPermissionContext`, are imported from `claude_agent_sdk.types`.

```python
from claude_agent_sdk.types import (
    PermissionResultAllow,
    PermissionResultDeny,
    ToolPermissionContext,
)


async def can_use_tool(
    tool_name: str, input_data: dict, context: ToolPermissionContext
) -> PermissionResultAllow | PermissionResultDeny:
    response = input("Allow this action? (y/n): ")
    if response.lower() == "y":
        return PermissionResultAllow(updated_input=input_data)
    else:
        return PermissionResultDeny(message="User denied this action")
```